An onboarding script at a property inspection franchise carves out a separate area of the Claude account for every new region. It was written against the company's earlier setup and reads a privileged secret from a password manager. After the move to Google Cloud, the developer can't find where to issue a replacement secret.

There is none to issue. Claude Models on Google Cloud (Anthropic managed) doesn't support API keys of any kind, and Admin API keys are included in that. The job itself is still possible from code: workspaces are available both in the Claude Console and through the Admin API. What changes is authentication. The script presents Google Cloud credentials, like every other call on this offering, and sends its workspace requests to the base URL without the workspace. The lookup of the stored secret can be removed.